**The `egress` block with `mode: closed` (self-hosted Claude Managed Agents, Kubernetes)**

`egress.mode: closed` in `cma-values.yaml`, the values file of the sandbox Helm chart, blocks internet access for the sandbox pods of self-hosted Claude Managed Agents on Kubernetes. Swap out the entire existing `egress` block for this one:

```yaml
egress:
  mode: closed
  closed:
    hosts:
      - name: cma-server.cma-server.svc
        address: 10.96.0.20   # your server's address
  cmaServer:
    pods:
      namespace: cma-server
      matchLabels:
        anthropic.com/role: server
    port: 8400
```

`10.96.0.20` is a placeholder for your server's cluster IP. The `cmaServer` settings open the path to the server pods on port 8400.